A protein scientist reviewing a panel of binder designs needs to know why the site was picked, which tools and settings ran, and how many candidates were generated, screened and kept at every stage. The reviewer also needs the points at which validation checks altered a decision, the method for selecting the final panel, an explanation of what each number measures, and a list of things to verify by hand. According to the Binder Gauntlet guide in Anthropic's anthropics/life-sciences repository, all of this is collected in one output file, `report.md`.